**Q: Added `forceLoginOrgUUID` to managed settings and now Claude Code won't start for anyone with `ANTHROPIC_API_KEY` set. Bug?**

A: That's expected. On a computer that sets `forceLoginOrgUUID`, Claude Code doesn't start a session that has `ANTHROPIC_API_KEY`, `ANTHROPIC_AUTH_TOKEN`, or `apiKeyHelper`. Ask developers to remove them, and remove `apiKeyHelper` from your managed settings. A gateway on the Enterprise Admin Console's **Connection** page doesn't need those keys.

If developers still need one, name your organization this way instead:

```json
{
  "allowedAdminConsoleOrgUUIDs": ["xxxxxxxx-xxxx-xxxx-xxxx-xxxxxxxxxxxx"]
}
```

This requires Claude Code 2.1.336 or later; earlier versions ignore it, so the computer ignores your console. Remove `forceLoginOrgUUID` and `forceLoginMethod` beside it. On a computer that also runs Claude Desktop on your provider, set `parentSettingsBehavior` to `"merge"`.